No API key or token is needed to test the merchant agent's Messages API runtime in Anthropic's `commerce-agents` repository. Running `pytest merchant-agent/runtime-messages-api/tests` uses a scripted model supplied by `commerce_common.testing.FakeClient`. Outside the tests, the default client of the `merchant_agent_runtime` package takes its credentials from the environment, where it looks for either a token with a base URL or `ANTHROPIC_API_KEY`.